**On-call runbook: cache writes are climbing on a Claude API service**

*Trigger.* `cache_creation_input_tokens`, the count of tokens written to the prompt cache, is higher than expected. Requests succeed, because caching failures raise no error.

**1. Split the writes by TTL.** The TTL is the lifetime of a cache entry. `usage.cache_creation` divides the total into `ephemeral_5m_input_tokens` and `ephemeral_1h_input_tokens`. Note which of the two grew.

**2. Ask whether a server tool explains it.** When a request already uses caching, server tools such as web search insert a 5-minute cache write after their results automatically. It appears at a position that your code never marked with `cache_control`. This is expected behavior and not an invalidator.

**3. Check for toggles.** Using web search differs from switching it on and off. A web-search toggle, a citations toggle, a `speed` change or an edit to the top-level system prompt each preserve only the tools cache and invalidate the system and messages caches. Look for recent code that varies any of these between requests.

**4. Don't close the ticket on `diagnostics: null`.** If the service uses cache diagnostics, the opt-in server-side request comparison available on some platforms, a null result says only that no divergence was found ahead of the last breakpoint. Confirm a hit through `cache_read_input_tokens`.

**5. Don't rely on reading the code.** A reviewer rarely notices a serializer with unstable output, a dependency that reorders JSON keys or fields, or a value that changes only from one request to the next. Capture full bodies of consecutive requests and compare them; those defects show up as a difference in the part that should have repeated unchanged.